**`PermissionResultDeny` (Python Agent SDK)**

`PermissionResultDeny`, imported from `claude_agent_sdk.types`, is the value that a `can_use_tool` permission handler returns to block a tool call in the Python Agent SDK. It can be built with a `message` and an `interrupt` argument. The fragment below sits inside the handler and refuses `Write` and `Edit` calls whose `file_path` begins with `/system/`. For the check to apply, those two tools must not appear in `allowed_tools`, since allow rules approve calls first.

```python
if tool_name in ["Write", "Edit"] and input_data.get("file_path", "").startswith("/system/"):
    return PermissionResultDeny(
        message="System directory write not allowed", interrupt=True
    )
```